**Q: My script asks Claude exactly one question and needs the answer. Do I really have to create a session and write a streaming loop in the Claude Agent SDK's V2 API?**

You don't. The V2 API includes a one-shot function, `unstable_v2_prompt()`, that returns the result directly. In TypeScript it is a single awaited call that takes the question and an options object:

```typescript
const result = await unstable_v2_prompt('Question?', { model: 'sonnet' });
```

Compare that with the session route, where `unstable_v2_createSession` is followed by `session.send()` and a `for await` loop over `session.stream()`. That route serves multi-turn conversations. The hello-world-v2 example in anthropics/claude-agent-sdk-demos runs the one-shot call with `npx tsx v2-examples.ts one-shot`, after `npm install`.